**Streaming a text response with the Claude API Ruby SDK**

Streaming means receiving Claude's response piece by piece while it is being generated, rather than in one block at the end. In the Claude API Ruby SDK, the way to stream is `client.messages.stream`. It accepts the usual message parameters, such as `model`, `max_tokens` and `messages`, and returns a stream object that carries helpers for reading the output.

Two of those helpers cover the common case. The first, `stream.text`, yields the text of the response as it arrives, so a program can iterate over it with `each` and print every piece. The second, `stream.accumulated_message`, waits for the end of the stream and then returns the message assembled from everything that was streamed. Final token usage is read from that message.

```ruby
stream = client.messages.stream(
  model: :"claude-opus-5-6",
  max_tokens: 64000,
  messages: [{ role: "user", content: "Write a haiku" }]
)

stream.text.each { |text| print(text) }

message = stream.accumulated_message  # waits for the end of the stream
puts message.usage.output_tokens      # final usage
```

Here the request goes to `claude-opus-5-6` with a limit of 64000 tokens. The `print` call shows the haiku as it is produced, and `message.usage.output_tokens` reports the final output token count afterwards.

The order of the two helpers matters. A program calls `stream.text` before `stream.accumulated_message`. Because `accumulated_message` runs through to the end of the stream, the stream has been consumed by the time it returns, and `stream.text` yields nothing on a consumed stream.